Chat controls on Claude Team and Enterprise plans cover two permissions: creating and modifying chats, and using projects. Both are granted to every built-in role, which means User, Admin, Owner and Primary Owner alike. Enterprise members set to "Custom roles" fall outside this rule, since their access depends on the custom roles assigned to their groups.